A brewery's tasting-notes generator calls Claude Opus 4.1 on Amazon Bedrock as `us.anthropic.claude-opus-4-1-20250805-v1:0`. Seeing the model marked deprecated, the developer copies a shutdown date from the Claude API's schedule into the team calendar and plans the migration around it.

That date may not apply to this deployment. Amazon Bedrock is a partner-operated platform, and on such platforms the partner sets the lifecycle dates. When a model is deprecated or retired on Bedrock can therefore differ from the Claude API timeline.

The calendar entry should come from Amazon Bedrock's model lifecycle page, which gives the current retirement date for any model there: https://docs.aws.amazon.com/bedrock/latest/userguide/model-lifecycle.html. Anthropic's Model deprecations page remains the place that defines the terms Deprecated and Retired.